Zoom Rooms Devices is a group of two API endpoints in the granular OAuth scopes reference of the Zoom plugin for Claude (Anthropic's `knowledge-work-plugins` repository). "Change Zoom Rooms app version" appears with both an `:admin` and a `:master` scope, whereas "Delete a Zoom Room user device" appears with an `:admin` scope only.

```
Change Zoom Rooms app version
  zoom_rooms:update:device_app_version:admin
  zoom_rooms:update:device_app_version:master
Delete a Zoom Room user device
  zoom_rooms:delete:device:admin
```